**Choosing a `thinking` setting by Claude model**

The `thinking` parameter of a Claude API request configures the model's reasoning, and the right value depends on the model. These questions settle it. The snippets use TypeScript object syntax.

*Is the model Claude Fable or Mythos 5/5.1/5.2, Opus 4.6 or later, or Sonnet 4.6 or later?* Choose adaptive thinking:

```typescript
thinking: { type: "adaptive" }
```

*Is it older than those?* Use the enabled form with a token budget, written `thinking: {type: "enabled", budget_tokens: N}`, where `N` is the budget.

*Can the parameter be left out?* On Opus 5 and later and on Sonnet 5 and later, a request with no `thinking` field runs with adaptive thinking. Leaving the field out does not switch thinking off on these models.

*Can thinking be disabled or given a budget on the newest models?* Not on Claude Opus 5.6, Claude Sonnet 5.6 or Claude Opus 5.5. Adaptive is the sole setting these three take. A request that uses `disabled` gets a 400 error, and so does one that sends `budget_tokens`.

*Should a streaming application show the reasoning?* If so, ask for it through `display`. Its default is omitted on Fable 5/5.1/5.2, Mythos 5/5.1/5.2, Opus 4.7 and later, and Sonnet 5 and later, which leaves the thinking text empty. Summaries require an opt-in:

```typescript
thinking: { type: "adaptive", display: "summarized" }
```

As an example of the combined result, a developer streaming from `claude-opus-5-6` who only wants the answer can drop `thinking` from the request, and one who wants visible summaries sends the `display: "summarized"` form.